When several Claude for Government organizations share one billing account, the agency may want to limit how much of the common balance a single organization consumes. Per-organization spend caps do that job. The account's seats also have to be split, with its seat pool divided among the organizations it funds. Both tasks fall to tenant administrators, who manage the tenant, the top level of the deployment.